**When round-tripped MCP state needs integrity protection**

If tampering could do nothing worse than make the request fail, a Model Context Protocol (MCP) server is allowed to skip integrity protection on state that a client returns to it. That is the only exemption. Once authorization, resource access, or business logic depends on the state, protection such as HMAC or AEAD is mandatory, and state that does not verify has to be rejected. Either way, the server must regard the value as controlled by an attacker. These rules of specification version 2026-07-28 govern `requestState`, the field echoed on retries in the Multi Round-Trip Requests (MRTR) pattern.